Where do the SDK and the CLI for Claude find your Developer API key, the secret created in the Claude Console for calling the Claude API? They take it from the environment, reading one specific variable automatically. Running `export ANTHROPIC_API_KEY="sk-ant-..."` with your own key fills that variable for the current shell session. The name must be exactly `ANTHROPIC_API_KEY`.